`textChunkLimit` and `chunkMode` are the two delivery keys in `access.json`, the config file of the iMessage plugin for Claude Code. `textChunkLimit` is the threshold at which outgoing text is split, and it defaults to 10000. iMessage has no length cap, so the split exists for readability. `chunkMode` picks the strategy: `length` cuts at the limit, and `newline` prefers paragraph boundaries.

```jsonc
"textChunkLimit": 10000,
"chunkMode": "newline"
```